Rafael, a platform engineer, had already persuaded the server team to combine their Claude Code settings with his organization's Claude Desktop policy. Even so, a remote session ran on a host with no working sandbox, though `sshHostSandboxUnavailable` was `refuse`, the value meant to stop SSH Code sessions there.

Combining doesn't give his policy the last word. With `parentSettingsBehavior` at `"merge"`, values in the host's managed settings still outrank the policy's values, and so do values in server-managed settings or in a Claude apps gateway's `code` settings. Looking at the host's managed settings, Rafael found `sandbox.failIfUnavailable` set to `false`. A `false` for `sandbox.enabled` loosens the sandbox the same way. He had the conflicting `sandbox` values removed from the host's managed settings and then checked the server-managed and gateway settings for similar entries.